**Q: We track loan applicants as Salesforce leads. After an agent helps someone through a form over Zoom co-browsing, how would I record that session on the lead?**

A: The Form Completion Assistant use case in the partner-built Zoom plugin (in the anthropics/knowledge-work-plugins repository) includes an example for this. Co-browsing means an agent views the customer's form live and guides them through it. The example function `logFormAssistance(leadId, sessionData)` calls `salesforce.leads.update` and writes four custom fields:

```javascript
// Log form assistance session to Salesforce
async function logFormAssistance(leadId, sessionData) {
  await salesforce.leads.update(leadId, {
    Form_Assistance_Date__c: new Date(),
    Assistance_Duration__c: sessionData.duration,
    Form_Completed__c: sessionData.completed,
    Agent_Id__c: sessionData.agentId
  });
}
```

`Form_Assistance_Date__c` gets the current date. The remaining three take the session's duration, whether the form was completed, and the agent's ID, all read from `sessionData`.